An engineering manager has a developer who contributes steadily to the Model Context Protocol (MCP) project. To get her formally recognized, he lines up two coworkers from the same company to vouch for her, since they know her work best.

That pairing falls short under SEP-2148, the MCP Contributor Ladder (created 2026-01-15, status Final), which defines the project's roles and advancement rules. Its Member nomination checklist requires 2+ different organizations among the sponsors, the people who back a nomination. SEP-2148 gives three reasons for cross-organization sponsorship. It prevents organizational capture of the contributor base. It ensures that contributors are recognized beyond their own employer. It keeps diverse perspectives in advancement decisions.

The developer therefore needs a sponsor from another organization, so that her sponsor list covers at least two.